Forty lines of hand-rolled paging code sit in a draft at a spreadsheet formula assistant, all to list what Anthropic has flagged recently. The Python SDK does this in a few lines through the Safety Cases API, a beta part of the Compliance API. On Claude Platform, `ANTHROPIC_ADMIN_KEY` holds a Console Admin API key created while that API was available to the organization.

```python
client = anthropic.Anthropic(api_key=os.environ["ANTHROPIC_ADMIN_KEY"])

cases = client.beta.compliance.review.cases.list(
    updated_at_gte="2026-11-23T18:15:34Z",
    order_by="updated_at",
    order="asc",
    limit=100,
)

for case in cases:
    print(case.id, case.status.type, case.updated_at)
```

The `for` loop requests further pages whenever it needs them, so `limit=100` is the page size and not a ceiling on the total. The timestamp is the largest `updated_at` read on the previous run, and a first run leaves it out.